A partner at a private equity firm has a banker asking for thirty minutes on Thursday about a company he has never heard of. He has a short teaser and wants to know whether the conversation is worth having, and what to type to get help with it.

The `deal-screening` skill in Anthropic's anthropics/financial-services repository is meant for this moment. Its stated uses are reviewing new deal flow, triaging inbound materials, and deciding whether to take a first call. It triggers on plain phrases such as "screen this deal", "review this CIM", "should we look at this", "triage this teaser" or "deal screening". A CIM is a confidential information memorandum, a seller's document on the business.

With the private-equity plugin installed, the partner can supply the teaser and write "should we look at this", wording that appears in the skill's trigger list.